**Suppose a Claude Managed Agents grant turns up with a claim my code has never seen. Is `invalid_grant` the right reply?**

Not for that reason. Ignore claims you don't recognize in a workload authorization grant, the short-lived JWT that Anthropic sends to your authorization server to identify an agent and its organization (beta, available by request).

Carry on with the usual checks: issuer, signature, type, audience, time, resource, `aud_tenant` if you use it, caller, scope and replay. If all of them pass, return a bearer token with its audience restricted to the `resource` value, regardless of the extra claim. Errors such as `invalid_grant` or `invalid_scope` are for a grant that fails one of those checks.